To keep payloads small, Sam's browser-automation harness for a QA team reports only the tabs that changed during the last action, and it often marks none of them as the current one. He wants to know whether that is acceptable when Claude is driving.

It isn't. In the Claude Messages API, the `browser_state` block that answers a browser toolset member call has a `tabs` array listing all tabs open after the call: the full inventory, not a delta. The array holds at most 100 entries and may be empty. Whenever it is non-empty, exactly one entry must carry `active: true`.

```json
"tabs": [
  {"tab_id": "a", "title": "Login", "url": "https://example.com/login"},
  {"tab_id": "b", "title": "Cart", "url": "https://example.com/cart", "active": true}
]
```

Sam changes the harness to enumerate every open tab after each call, flag one as active, and send an empty array when no tabs remain.